A conference organizer named Piotr has an event page, generated through the Claude API, on which nothing stands out. Titles are weight 600 over body text at 400, and they are only about one and a half times larger.

Those are the values that the typography-only prompt in the Claude Cookbook guide "Prompting for frontend aesthetics" (October 21, 2025) steers away from. This prompt is a fonts-only block in `<use_interesting_fonts>` tags, and one of its lines asks for extremes:

```text
**Use extremes:** 100/200 weight vs 800/900, not 400 vs 600. Size jumps of 3x+, not 1.5x.
```

Very light weights of 100 or 200 are set against heavy weights of 800 or 900, and sizes jump by a factor of three or more. Piotr adds the typography block after his base system prompt, separated by a blank line. The guide's Python notebook sends that combination to `claude-sonnet-5-5`.